Callbacks in the Zoom Windows Meeting SDK require a Windows message loop. An app that leaves the loop out can register its listeners and still see no effect, and the partner-built Zoom plugin's troubleshooting notes point to the Windows Message Loop Guide for the fix. A registration like the following is where the problem appears:

```cpp
chatCtrl->SetEvent(new ChatCommandListener());
```

The plugin's architecture guide lists this symptom under the heading "SetEvent() Does Nothing".